An agency has four client projects, each on a different front-end framework, and all four need embedded video calls. Oskar, the technical lead, wants to tell each team where to look when something breaks on its stack.

The ui-toolkit skill of the partner-built Zoom plugin, in Anthropic's knowledge-work-plugins repository, names framework-specific trouble spots for the Zoom Video SDK UI Toolkit. In React they are SSR, hydration and cleanup. In Vue they are reactivity and lifecycle. In Angular they are module imports and AOT. In Next.js they are App Router and basePath.

The Next.js team gets a concrete check. When the app is deployed under a subpath set with `basePath`, API routes are fetched with the full path:

```typescript
fetch('/your-app-path/api/token', { ... })
```

If the API returns HTML rather than JSON, the skill says to check basePath in the fetch URL.